When a business purchases Claude API access through you, its registration as an end customer can record the company's name, the fact that it is a buyer of access, and a reference value. The company needs a single user profile, however many people work there. In the Python SDK those three details map to `name`, `access_type="passthrough"`, and `reference_id` placed within `external_user_details`:

```python
profile = client.user_profiles.create(
    name="Example Corp",
    access_type="passthrough",
    external_user_details={"reference_id": "cust-123"},
)
```

Keep the returned `uprof_` ID on your own customer record, as the call isn't idempotent.